**Getting Sonnet 5.5 to start its reply without reasoning first**

Sonnet 5.5 cannot have thinking fully disabled on the Claude API, but it can drop the reasoning that normally comes ahead of a reply's first output while still reasoning lightly from one tool call to the next. No Sonnet 5.5 setting reduces thinking further than this one, and it is available only at effort levels up to and including `high`. The request sets it as follows:

```
thinking: {"type": "between_tools"}
```